The facts a recruiter needs for a hiring summary are scattered. Some sit in the software Lena's company already uses, some are on pages open in her browser, and the rest are in documents. She wonders whether delegating the summary to Claude means collecting all of it by hand first.

Cowork, the mode of Claude that Anthropic says goes beyond chat to delegate real, multi-step work, has tools for gathering context. Anthropic names three places the context can come from: a user's existing tools, browser, and documents. Those are the same three places where Lena's material lives. To see how it works, she can watch Anthropic's on-demand webinar "Cowork Workshop: Foundations," which walks through these tools and includes connecting your tools among the steps for a first task.